Skills in Claude Code are packaged instructions for specific task types, and they work through progressive disclosure: specialized workflows and domain knowledge load only when the task calls for them. This keeps that material from competing for context space in every session. Anthropic's May 14, 2026 article on large codebases gives two examples. A security review skill loads when Claude is assessing code for vulnerabilities, and a document processing skill loads when a code change is made and documentation needs updating.